Termination review in the Claude for Legal `employment-legal` plugin is a skill that reviews a termination and detects high-risk flags. It is invoked as follows:

```
/employment-legal:termination-review
```

The plugin's README sets a limit on the skill's role, stating that it "is NOT a replacement for the conversation with HR and the manager." The README describes it instead as a checklist that catches the thing everyone forgot.